**What's an "active profile" in the `ant` CLI, and how do I undo a switch?**

The active profile is the one that Anthropic SDK clients and `ant` commands use when they don't name a profile. Signing in with `--profile`, for example as an admin to add a Claude API telemetry destination, makes the named profile the active one. The exception is `ANTHROPIC_API_KEY`: while that variable is set, those clients and commands don't use the active profile.

To go back, run `ant profile activate` with the profile that was active before. You don't need to remember its name, because the sign-in prints it.